**`/threads/{thread_id}/stream`**

This path streams one thread of a Claude Managed Agents session, such as a child agent's thread in a multiagent run. The full endpoint is:

```
GET /v1/sessions/{session_id}/threads/{thread_id}/stream
```

The path has no `events` segment, so `/threads/{thread_id}/events/stream` is wrong. Thread endpoints are beta-gated and require the managed-agents beta header, `managed-agents-2026-04-01`. A 404 response from the thread stream URL means either that the path is wrong or that this header is missing.